**Escape hatches and their separate availability**

Cache-preserving escape hatches on the Claude API cover tool, system-prompt and `effort` changes. Each moves the change from the top-level request into a system message inside `messages[]`, after the cached prefix. They are not gated together. The `effort` form, behind the beta `mid-conversation-output-config-2026-07-01`, works on Claude Fable 5.2 and 5.1, Claude Mythos 5.2 and 5.1, Claude Opus 5.6, 5.5 and 5, Claude Sonnet 5.6 and 5.5, and Claude Haiku 5.5 (thinking on only):

```json
{"role": "system", "content": [], "output_config": {"effort": ...}}
```